Adaeze starts her first on-call rotation next week and wants to see what order to work in when automated builds begin failing. The fictional test fixture INC-2002, in Anthropic's oncall-kit repository, models one sequence for a continuous integration (CI) failure-rate alert. Its invented responder, Priya Shah, handles `ci-failure-rate` in seven steps:

1. She acknowledges the alert: "on it."
2. She scopes the failure rate by pipeline, 6h versus yesterday:

```
sum(ci.test.failures) by (pipeline)
```

3. She checks the timeline: the releases feed and merges to `ci/` paths in the last 2h.
4. She pulls one full failure log and reads it, "not just the summary."
5. She states the root cause: a runner image update broke an env var, failing all pipelines.
6. She applies a fix by pinning the previous image.
7. She resolves at +41m, only once metrics are back to baseline.

The evidence comes before the diagnosis.